Dev manages a customer service floor where agents are trying out an AI tool. Each week he receives a large export of figures, and nobody who opens it can tell what to do next.

In the pilot review cadence suggested by Anthropic's Enterprise AI Transformation Guide, regular stakeholder reviews exist to translate raw metrics into actionable insights. The weekly dashboard behind them should do three jobs. It should highlight adoption trends, and the guide's own example is showing that customer service adoption grew week-over-week. It should identify struggling user segments. It should also flag any quality issues. Dev could rebuild his export around those three questions: how adoption is moving, which groups of users are having trouble, and where output quality has slipped.